Beta headers on Claude Platform give access to experimental features and new model capabilities before those become part of the standard API. One example is `agent-memory-2026-07-22`, which is required for Claude Managed Agents memory store requests on the Claude API, Claude Platform on AWS, and Claude Models on Google Cloud (Anthropic managed). Memory stores are a beta feature that lets an agent keep information across sessions.